**Q: I've been treating the MCP Python SDK repo as the definition of the protocol. Is that where the full list of message types lives?**

No, the SDK repository is not where the protocol is defined. The complete list of Model Context Protocol (MCP) message types is in the official MCP specification repository on GitHub. That repository is kept separate from the SDK repositories, such as the ones for the Python and TypeScript SDKs. The specification is the authoritative source for how MCP should work. If you want to know which message types exist, or how the protocol is supposed to behave, check the specification rather than inferring the answer from one language's SDK.